A view of campaign performance that takes in every connected Google Ads, Microsoft Ads (Bing Ads) and Yahoo! JAPAN Ads account is available in Claude through a slash command. The command is part of the Windsor.ai for Search Ads plugin, which Windsor.ai makes and the Claude marketplace lists. To get that report, a user runs `/campaign-report`.